An administrator who has moved a Linux host to preinstalled programs for Claude Desktop SSH remote sessions may notice that users' home directories still contain earlier program copies. This is expected, because Claude Desktop leaves behind whatever it uploaded before `sshHostProgramsPreinstalled` was turned on and doesn't delete it. Clearing the files is a manual job for each SSH user, done after all devices reaching the host have the key on and no work uses the copies. The leftovers are in `~/.claude/remote/srv/` and `~/.claude/remote/ccd-cli/`.